**Q: "Couldn't verify your organization's Remote Control policy" in Claude Code. Is that the same as being blocked?**

It reports an error and nothing more: Claude Code tried to read your organization's policy for Remote Control and hit a problem doing so. Remote Control is the feature that connects claude.ai/code or the Claude mobile app to a session running on your machine. Treat this message the way you would treat its relative, "Couldn't verify Remote Control eligibility", because the two share a fix. Retry when the machine has network access, or run `claude doctor` to get details. An actual policy block has different wording, "Remote Control is disabled by your organization's policy".